**Where do I see what Claude actually changed in the desktop app before I open a PR?**

The Code tab of the Claude Desktop app has a diff view for this. It walks you through Claude's modifications one file at a time, so you can check the work before any pull request exists. There are two ways in. The session details panel, the set of cards beside the chat, has a **Changes** card showing line counts like `+12 -1`, and clicking those counts opens the diff. Selecting **Changes** opens it as well.

Cloud sessions have one catch: their diff against the base branch can omit changes that haven't been pushed yet. If something you expected is missing from a cloud session's diff, unpushed work may be the reason.